**`claude plugin details <name>`**

`claude plugin details <name>` is a shell command that shows what an installed Claude Code plugin adds to your sessions.

```bash
claude plugin details <name>
```

Its `Always-on` line gives the number of tokens that the plugin adds to every session where it's enabled. The output also has per-component rows, which show which of the plugin's skills or agents contributes most.